**Q: We run a little shop on Shopify and I keep discovering we're out of our best sellers when a customer asks for them. It's embarrassing. Is there anything in Claude that watches stock?**

The skill you want is `inventory-planner`, part of Claude's Small Business plugin (available on Pro, Max, Ultra, Team, and Enterprise plans). A skill is a set of task instructions that Claude follows. This one tracks how fast each item sells, warns you before you run out, and drafts the reorders.

Shopify is one of its default tools, along with Square, Intuit QuickBooks, NetSuite and Google Calendar. Claude shows you the result before anything is sent, so you read the drafted reorders first.